**Staying within the tested Mac configuration for agent memory**

Anthropic's testing of the Mac setup for memory stores in Claude Managed Agents self-hosted sandboxes (beta) used the `ant` CLI worker on macOS 26.7.1. Pointing `/mnt` at a directory of your own choosing is possible, but it moves you outside what was tested, and the `mnt` line in `/etc/synthetic.conf` must then name your directory. To keep to the only link target that was tested, use `/System/Volumes/Data/mnt`.